`https://api.anthropic.com/v1/compliance/transparency_log/` is the Compliance API base path for the Access Transparency transparency log (beta). Six read-only endpoints live under it:

- `GET /checkpoint` returns the latest signed checkpoint.
- `GET /keys` returns the verifier key set.
- `GET /inclusion` returns an inclusion proof for one event.
- `GET /consistency` returns a consistency proof from a checkpoint you hold to the latest one.
- `GET /tile/{level}/{index}` returns a Merkle hash tile.
- `GET /tile/entries/{index}` returns an entry bundle of leaf bytes.